Sums, counts and averages aggregated by row and column are the kind of pivot-style, cross-tab analysis that a Blazor app can show with an interactive pivot grid. DevExpress supplies one as the Blazor Pivot Table, `DxPivotTable`. Building and configuring that component is covered in the Claude marketplace plugin DevExpress Blazor Components by the skill `devexpress-blazor-pivot-table`.